**Meeting minutes: prompts for the chart-reading pipeline**

*Purpose.* The pipeline sends dense sales charts to Claude and stores the extracted figures as JSON. Candidates are Claude Sonnet 5.5, Claude Opus 5.5 and Claude Haiku 5.5.

**1. Images and JSON.** Dana mapped Anthropic's model prompting guides to the job. Sonnet 5.5 differs in complex visual inputs and in JSON output on reasoning tasks. Opus 5.5 differs in tools for complex visual inputs. Haiku 5.5 differs in JSON output with your own tools.

**2. Thinking.** Marco noted that two candidates have a thinking topic: running without up-front thinking for Sonnet 5.5, and prompts written for thinking disabled for Opus 5.5. Other models have different entries, which the team should not mix in. Claude Sonnet 5.6 has reducing thinking. Claude Fable 5.1 and Claude Mythos 5.1 have passing thinking blocks back unchanged. Claude Sonnet 5 and Claude Opus 4.8 have effort and thinking-depth calibration.

**3. The existing Haiku step.** A follow-up agent still runs on Claude Haiku 4.5. Moving it to Haiku 5.5 means reviewing effort levels, search, JSON output with your own tools, early stopping in long agent prompts, verification on coding tasks, mid-turn user messages, system prompt adherence in chatbots and safeguard refusals.

**4. Prompt clarity.** Lee, who is new to the project, read the extraction prompt and could not tell which axis to read first. The group agreed that this predicts confusion for Claude, which is like a brilliant new employee who lacks context on the team's norms and workflows. Step order matters here, so the instructions become a numbered list.

*Actions.* Dana reads the Sonnet 5.5 and Opus 5.5 guides. Marco reviews the Haiku 5.5 topics. Lee rewrites the steps and tests them on another colleague with minimal context.